Which revision of a repository skill does a long-running Claude Managed Agents session work from? The one present when the session began, because skill scanning happens once at that moment. Commits arriving mid-session go unnoticed by the scan, as do repositories mounted after the start; starting a new session is how edited skills take effect. The scanned state is the repository's default branch, unless a branch or commit was specified in the `github_repository` resource's `checkout`.